**One number for comparing what Claude models cost on your task**

After running several Claude models on the same eval cases, you need a single figure that sets their costs side by side. Start by adding up the price of all the calls that a model made during its run; that total is called the run cost. Then count the tasks that the model completed and divide the total by that count. The quotient is the cost per completed task, the measure used for the comparison.